**A redirect URI on localhost or a different port**

Suppose the OAuth client for a managed MCP server was registered with a redirect URI on `localhost`, or on a port that isn't `53280`. Claude Desktop then needs those values from the registration. Under **Bring your own client** in the Enterprise Admin Console, copy the host into **Callback host** and the port into **Callback port**. Skip this step when the identity provider is Microsoft Entra ID: any loopback port is acceptable there, so the two fields should be left blank.